**TypedDict instead of a plain dict for `output_format`: a valid workaround on 1.x?**

I assumed only bare dict literals were the problem. If I build my schema as a TypedDict, will `messages.count_tokens()` in the `anthropic` Python SDK keep accepting it?

**Answer:** No. A TypedDict value is treated the same as a plain dict. Three helpers accepted a dict for `output_format` on 0.x: `messages.stream()`, `messages.count_tokens()` and `beta.messages.stream()`. On 1.x each of them raises `TypeError` for a dict or TypedDict in that argument. Pass the schema through `output_config` instead:

```python
# 0.x
client.messages.count_tokens(..., output_format={"type": "json_schema", "schema": schema})

# 1.x
client.messages.count_tokens(..., output_config={"format": {"type": "json_schema", "schema": schema}})
```

The `output_format` argument survives on these three helpers only for a type, such as a Pydantic model class.